**Q: My sync script fetches a Claude Tag domain entry, tweaks it, and posts it back as an update. Can I just send the entire object I got from the GET, or do I need to trim it first?**

Trim it. For a read-modify-write cycle in the Claude Tag API (in beta, limited to Claude Enterprise organizations), the update body should hold only `match` and `action`. Drop the response-only fields such as `id`, `type`, `bundle_id`, `read_only`, `created_at`, and `updated_at`.

One more field sits a level down. The `match` object in a response includes `condition`, an extra test on the request written in Common Expression Language (CEL), which is `null` when the entry has none. The Claude Tag API can't set `match.condition`, so remove it from `match` before you send the update.